**Q: Chatty question, sorry! I've drafted a long system prompt paragraph telling Claude to keep answers short, hoping to cut spend. Cost is my eval hill-climb goal. Should I just run a round and see?**

Do the arithmetic first, because the paragraph costs tokens too. When the goal is cost and the candidate change is prompt text, price the instruction before testing it:

```
per-request input tokens × requests per case
```

Weigh that against the saving you predict. For example, a 300-token paragraph in a workflow that makes 10 requests per case adds 3,000 input tokens per case. If the shorter answers are predicted to save less than those tokens cost, the candidate is disqualified on paper and you haven't spent a round on it.